**Anatomy of a redacted memory version (Claude Managed Agents)**

Every mutation of a memory in a Claude Managed Agents memory store leaves behind a memory version, an immutable snapshot whose ID starts with `memver_...`. A memory store is a workspace-scoped collection of small text documents that persists across sessions, and the feature is in public beta. The snapshots are what make auditing and rollback possible. They also keep old text, so a secret or a piece of PII that was once written remains in the history after the memory is edited.

Redaction exists for that problem. It is meant for leaked secrets, PII and user-deletion requests, and it works on one historical version at a time, addressed by version ID. In the Python SDK:

```python
client.beta.memory_stores.memory_versions.redact(version_id, memory_store_id=store.id)
```

The effect differs by field:

| Field | After redaction |
| --- | --- |
| `content` | Cleared |
| `content_sha256` | Cleared |
| `content_size_bytes` | Cleared |
| `path` | Cleared |
| `created_by` | Kept |
| `operation`, timestamps and other fields | Kept |
| `redacted_at`, `redacted_by` | Recorded |

The cleared `path` is easy to overlook. A redacted version no longer says where the memory was located, so a tool that labels versions by path needs another label for it, such as the version ID.

What remains is the audit trail. `created_by` still names the actor behind the original change, while `redacted_by` and `redacted_at` name who scrubbed the version and when.

Credentials, API keys and tokens should never be written to a memory store in the first place, because memories are returned verbatim into later sessions that mount the store. Vault `environment_variable` credentials are the place for them. When a secret has already been written, delete the memory and redact each affected version.